**The `blocked` control on a connector tool**

`blocked` is a per-tool control that an organization can place on a claude.ai connector (an MCP server from claude.ai). Claude Code filters a blocked tool out before Claude sees it, so the tool is absent from Claude's tool list. You can still see it in sessions where Claude Code fetches connectors itself (terminal, VS Code, JetBrains, Agent SDK): the `/mcp` tool list shows it with the mark `turned off by your organization`.